**`view` of an empty `/memories` succeeds**

`view` on `/memories`, the root directory of the Claude API memory tool, is a valid call even when the store holds no files yet. A client-side handler should not answer that first call with an error. `BetaLocalFilesystemMemoryTool`, the local-disk implementation in the Python and TypeScript SDKs, replies with the usual directory-list header and then a single line giving the size and path of the empty directory itself.